**Where's the reason code for a non-active exemption?**

*Q:* An end customer applied to Anthropic for zero data retention (ZDR), but `data_retention_exemption.status` on their Claude API user profile isn't `active`. Which field explains why?

*A:* None does; the response gives no reason. Keep their requests in the workspace with 30-day retention and work through these in order:

1. Ask the customer whether the application is in review, declined, or still approved.
2. Ask whether they linked the user profile to the organization that Anthropic approved.
3. Confirm that you meet every prerequisite, accepted the Platform Zero Data Retention terms, and set the profile's `access_type` to `application`.
4. If they're approved and the status still isn't `active`, ask your account team to have Anthropic check the user profile.